**Q: `bash` is enabled on my session's agent now, but the model had no list of my sandbox skills. What could cause that on Bedrock?**

Two situations can leave the list missing in Claude Managed Agents on Amazon Bedrock. The first is a sandbox that is slow to start. The second is timing: the `bash` settings on the session's agent changed to allow the list only after the session's first model request. If you enabled `bash` partway through the session, the second case may be yours.

When the list of skills is missing, the model gets only the path of the sandbox skill folder, which is the folder of skills for the session's sandbox. It must then find the skills itself.